The archived state of an environment in Claude Managed Agents (beta) is entered through ArchiveEnvironment and is never left. After the call, the environment is read-only. Sessions that already exist continue, while new sessions cannot reference the environment. No unarchive operation exists, because archived is the terminal state.

```
POST /v1/environments/{environment_id}/archive
x-api-key: <key>
anthropic-version: 2026-10-21
anthropic-beta: managed-agents-2026-04-01
```